**Getting a response or code block out of Claude Code**

To take text from one of Claude's replies in Claude Code, use `/copy`, which places the latest response on the clipboard. An earlier reply is reached by counting back from the newest, with `/copy 2` giving the one before last. If the reply contains code blocks or blockquotes, a picker appears and offers each block or the whole response. When working over SSH, the picker's `w` key is helpful, since it saves the selection to a file in place of the clipboard.